**I'm new to the Zoom Meeting SDK on Windows. Where do the token and meeting details go? I assumed I'd hard-code them in the `.cpp` file.**

They go in a separate file instead. The quick start in the Windows Meeting SDK skill of the partner-built Zoom plugin (Anthropic's knowledge-work-plugins repository) has you create `config.json` with four keys: `sdk_jwt`, which holds the JWT token, plus `meeting_number`, `passcode` and `zak`.

```json
{
  "sdk_jwt": "YOUR_JWT_TOKEN",
  "meeting_number": "1234567890",
  "passcode": "password123",
  "zak": ""
}
```

The values above are placeholders to replace with your own. In the skill's example, `zak` is left as an empty string.